# Decision guide: rolling out Claude Code 2.1.328 on third-party providers

Claude Code 2.1.328 shipped on November 19, 2026. Teams that reach models through Amazon Bedrock, Google Cloud's Agent Platform, Microsoft Foundry or Claude apps gateway have four questions to settle.

**Do you want auto mode for Claude Opus 4.6 and Sonnet 4.6?**
The release added auto mode, one of Claude Code's permission modes, for these two models on all four platforms. An interactive session with no permission mode starts in it. On third-party providers, plan mode and Bash prompts for Opus 4.6 and Sonnet 4.6 were also changed to use and offer auto mode, as on newer models. If you want neither of those two, `disableAutoMode` turns both off.

**Does any workflow depend on a closed session carrying on?**
If so, revise it. Claude Desktop and Agent SDK sessions on third-party providers were changed to end the turn when closed with a question open, instead of continuing unanswered. The same applies with telemetry or feature flags off.

**Is `sandbox.failIfUnavailable` set?**
If it is not, the new reporting for a sandbox that can't start applies: the next sandboxed Bash command is refused, and it says that the sandbox is off for the session. The change does not cover setups where the setting is in place.

**Are telemetry and gateway policies configured correctly?**
Run `claude doctor` or open `/status`. Both gained a notice for an OpenTelemetry exporter that has no endpoint and whose data would likely be lost. Gateway operators should read the startup output, because the Claude apps gateway gained a warning for a policy whose `maxEffortLevel` is not a valid effort level.